# Worked example: from "search for the migration" to an answer

This walkthrough follows one query through the instructions that the search-strategy skill gives Claude. The skill is part of the enterprise-search plugin in the GitHub repository anthropics/knowledge-work-plugins, and the query is one of its own made-up samples.

**The query is ambiguous.** A user types "search for the migration". The skill favors a single focused clarifying question over guessing, but only where genuinely distinct interpretations would produce very different results, or where the ambiguity would significantly affect which sources (connected tools) to search. In its sample, the reply begins "I found references to a few migrations. Are you looking for:" and lists three numbered options: the database migration (Project Phoenix), the cloud migration (AWS → GCP) and the email migration (Exchange → O365).

**The search runs.** Suppose the user picks the database option. Under the skill's flow, Claude decomposes the request into per-source queries for `~~chat`, `~~email`, `~~cloud storage`, Wiki and `~~project tracker`, where the `~~` names are placeholders for connected tools. The queries execute in parallel.

**The results are thin.** If the initial queries return too few results, the skill calls for broader ones. Its separate sample of broadening starts at "PostgreSQL migration Q2 timeline decision", widens to "PostgreSQL migration", widens again to "database migration", and ends at its broadest with "migration".

**The answer is assembled.** Once results are in, the flow moves to a stage that merges, ranks and deduplicates them. The final output is a synthesized answer.